The tech lead of a small logistics team has two complaints. The coding assistant needs guidance on how each folder of the repository is meant to work, and the team's written notes go out of date as the code changes.

Both complaints match practices listed for a Code with Claude session on claude.com, given by the founder behind Elisa, a Claude Code hackathon-winning project. The first practice is to place a file named CLAUDE.md at every directory level, where it serves, in the session description's words, "as a system prompt for the codebase". The second is to keep a staleness table "so docs never rot". The description presents both as ways of keeping Claude Code architecturally coherent at roughly 10,000 lines of code per day. Following them, the lead would add a CLAUDE.md at each directory level and maintain such a table.